One sentence about a notable milestone (funding, growth rate, customer names) earns a candidate's trust, according to the hiring guidance in Anthropic's Small Business plugin, provided the company has such a milestone. That sentence sits within a short description of 3–4 sentences explaining the business, its customers and why the work matters, kept honest, specific and free of buzzwords. In the job-post-builder skill's Job Post Structure Guide, this description is headed About the Company.